The first exchange in a Portuguese conversation tutor works. On the learner's second sentence, the app declares the turn finished before the agent has replied.

The cause is history replay. A Python client for a Claude Managed Agents session with async tools (`async_tools={"type": "enabled"}` at creation) reads the session's history on each connection, because a stream sends only new events. That history can hold an earlier turn's `session.status_idle` event that the loop hasn't handled, and an idle other than `requires_action` ends the loop. Before sending the new `user.message`, the client therefore lists earlier idles and adds their IDs to `seen`, the set of event IDs that the loop skips.

```python
message = {"type": "user.message", "content": [{"type": "text", "text": text}]}
for event in client.beta.sessions.events.list(session.id, types=["session.status_idle"]):
    seen.add(event.id)
client.beta.sessions.events.send(session.id, events=[message])
```

This pattern assumes one turn at a time, on a session that the same process created.